When an alert is serious enough to page someone, it should reach a human through the team's established pager, with no AI step in between. PagerDuty, or whatever deterministic alerting a team already runs, therefore remains responsible for deciding that something is wrong. Claude's ongoing job is downstream: monitoring the alert channels and triaging alerts after they fire. This division, which keeps Claude out of the detection path entirely, is how detection is wired in Anthropic's oncall-kit.